**Injecting custom audio and video before joining**

Feeding your own media into a session with the Zoom Video SDK for Linux has an ordering rule: the virtual devices go into the session context first, and the join comes afterwards. Custom microphone audio is assigned to `session_context.virtualAudioMic`, and custom video to `session_context.externalVideoSource`. A headless setup that needs a virtual speaker uses `session_context.virtualAudioSpeaker`.

```cpp
// Set BEFORE joining
session_context.virtualAudioSpeaker = new MySpeaker();
session_context.virtualAudioMic = new MyMic();
session_context.externalVideoSource = new MyVideo();
```